**Getting a cited summary of text you chunked yourself (Python)**

Suppose an application has already divided its text into pieces and wants a summary from `claude-opus-5-6` that cites those pieces. The user message needs two items: a `document` block listing the pieces as text blocks with citations enabled, and a `text` block asking for the summary. Such a document is a custom content document, and the Anthropic Python SDK submits it to the Messages API through `client.messages.create`.

```python
client = anthropic.Anthropic()

document = {
    "type": "document",
    "source": {
        "type": "content",
        "content": [
            {"type": "text", "text": "First chunk"},
            {"type": "text", "text": "Second chunk"},
        ],
    },
    "title": "Document Title",
    "context": "Context about the document that will not be cited from",
    "citations": {"enabled": True},
}

response = client.messages.create(
    model="claude-opus-5-6",
    max_tokens=1024,
    messages=[
        {
            "role": "user",
            "content": [
                document,
                {"type": "text", "text": "Summarize this document."},
            ],
        }
    ],
)
print(response)
```